Per-group project rows can add up to more than the organization's total. That happens because a user who held several RBAC groups during a covered UTC day is attributed to each of them, so the rows are not an exclusive partition. A per-member breakdown is also available, and both kinds add the dimension value to each row and paginate via `next_page`. On Get Project Usage, the Claude API's beta endpoint for Claude Enterprise with the `read:analytics` scope, the parameter is `group_by[]`, accepting `rbac_group_id` or `user_id` (100 entries maximum, 400 for anything else).

```
GET /v1/organizations/analytics/projects?group_by[]=rbac_group_id
```